A civic-news site digests four-hour city council transcripts. Eight agents run side by side on the Claude API, each wrapping the transcript in its own wording to extract votes, budget items, public comments and so on. Their answers are short, so nearly all the spend is input.

When input cost dominates like this, the design should turn prompt cache writes into reads. Prompt caching reuses a stored prefix (the start of a prompt, up to a `cache_control` marker) only if the bytes match exactly, so eight differing prompts write eight entries. Two restructurings help. One is to run fewer parallel lanes over a byte-identical shared prefix, with each task's question placed after the marker. The other is to have a single worker make eight sequential passes. If lanes remain, start one and await its first streamed token before launching the rest, because entries are unreadable until then.